When event counts shift in Google Analytics 4 (GA4), or when a measurement specification needs drafting, the work can be done while leaving settings unchanged. A Claude marketplace skill built for both tasks audits key-event trends, parameter availability, event taxonomy and the counts themselves. It comes with the plugin Google Analytics Skills – Automations.app and is named `ga4-events-and-key-events`.